# Renaming RBAC Groups in the Claude API

An RBAC Group (RBAC stands for role-based access control) is an organization-level object in the Claude API that carries a name and a list of role IDs. The Update RBAC Group endpoint changes that name. It is called as `POST /v1/organizations/rbac_groups/{rbac_group_id}`.

Two conditions decide whether the endpoint is usable. The first concerns the organization: the RBAC Groups API, this endpoint included, is open only to Claude Enterprise organizations. The second concerns where the group came from. Each group has a source type, and the value `"scim"` marks a group that an identity provider provisioned. Such groups cannot be modified through the API, so Update RBAC Group has no way to rename them.

The request body is small, because `name` is its sole parameter. The field is optional and accepts either a string or null. A string value has a minimum length of 1 and a maximum length of 255, which rules out both the empty string and anything longer than 255. Since no other body parameter exists, the endpoint is a tool for renaming and does not accept a new list of roles.

Group names are not checked for uniqueness. An administrator can give a group the name "Engineering" even when another group in the organization is already called "Engineering". The group being updated is chosen by the ID in the URL, never by its name, so two groups with matching names remain distinct targets for this endpoint.